Mateo manages marketing for a chain of bakeries, and the material he needs checked is scattered. One draft sits in a chat message, another in a Notion page, a third is already live on the website, and there is a stack of five flyers.

None of it has to be retyped into one format. The `brand-review` skill in Anthropic's Marketing plugin, published in the knowledge-work-plugins GitHub repository, accepts content in four forms: pasted directly into the conversation, given as a file path or knowledge base reference (a Notion page or shared doc, for example), given as a URL to a published page, or submitted as multiple pieces for batch review. Mateo can paste the chat draft, point to the Notion page, share the live page's URL and hand over the five flyers as a batch.